Marisol, a freelance developer who builds booking sites, wants Claude Code to split a review among several cooperating helpers that talk to each other. She has changed no settings since installing it and wonders whether something must be switched on first.

It must. The feature she wants is agent teams, where one Claude Code session leads and others work as teammates. It is experimental and disabled by default. To enable it, she sets the environment variable `CLAUDE_CODE_EXPERIMENTAL_AGENT_TEAMS` to `1`. There are two places to do that: her shell environment, or the `env` block of settings.json:

```json
{
  "env": {
    "CLAUDE_CODE_EXPERIMENTAL_AGENT_TEAMS": "1"
  }
}
```

Either route works. She also needs an interactive session, since Claude does not spawn teammates in non-interactive mode with the `-p` flag. Known limitations remain around session resumption, task coordination and shutdown behavior.